Joe Tustin, Principal Technologist, Applied AI at the cybersecurity company Cyera, argued against refusing employees AI tools in Anthropic's Cyera case study, which covers the company's rollout of Claude Enterprise to roughly 1,500 employees. His words were: "Saying no AI is not a strategy. You end up with people that use AI on their own, completely outside their company's network."